# Poll or stream? Choosing how to read MCP events with mcpdo

The experimental `mcpdo` client, part of the MCP Inspector package, offers two ways to receive occurrences from the Events extension (`io.modelcontextprotocol/events`). Both have the same precondition. The extension is defined only from the 2026-07-28 protocol onward, so the connection must be opened with `--era modern` or from a catalog entry with `protocolEra: "modern"`, and the server must advertise it. Otherwise either command stops with `events_unsupported` before anything is sent.

## Choose `events/poll` when you decide when to check

```bash
mcpdo @my-server events/poll deploy.completed region:=us-west1 --cursor cur_3
```

One invocation is one poll. It prints the occurrences plus a `cursor`, a position marker that you hand back through `--cursor` on the next run. Leaving `--cursor` off starts from now. The event name and arguments can also be given as `--event-name` and `--event-arg`.

## Choose `events/stream` when the server should push

```bash
mcpdo @my-server events/stream incident.created
```

This opens a push subscription on the connection and writes a line for each message: `subscribed`, `active`, `event`, `gap`, `error` or `reconnect`. It runs until Ctrl+C. Should the server end the subscription, a final `terminated` line gives the reason and the command exits, so a script reading to EOF notices the end. `--cursor` resumes a stream from a known position.

Each `event` line in a stream also carries a verdict on its payload against the event type's schema: `valid`, `invalid` with a `payloadError`, or `unchecked`. Reconnection from the last cursor, de-duplication by `eventId` and that validation come from the subscription engine shared with the Inspector TUI and web client. Payloads are untrusted and appear only as JSON.